**Setup tokens on two installs**

Using a setup token on both installs of a two-cluster Claude Enterprise MCP tunnel fills the tunnel's certificate authority (CA) capacity. An install is one copy of the tunnel stack on a cluster or host, and each one with a setup token adds a CA. Two of them add two, which is the most that a tunnel holds. At that point there is no spare place for a CA replacement. Clusters that share your own CA keep that place open.